**Q: Once a trial is terminated early, I figure safety monitoring ends and the partial data just get shelved. Is that how the clinical-trial-protocol skill handles it?**

That is not what it describes. Under Anthropic's clinical-trial-protocol skill (anthropics/life-sciences), enrolled participants continue safety follow-up per protocol or on an abbreviated schedule. Adverse events (AEs) are followed until they resolve or stabilize, and participants are encouraged to complete a final safety visit. All data up to the termination point are collected and entered, and the database gets a final lock. The available data are analyzed, and a final study report goes to FDA and the IRB (institutional review board). Results are posted on ClinicalTrials.gov per 42 CFR Part 11, if applicable.